**Our support bot on Claude Managed Agents takes one question at a time. Sometimes a question needs lots of reading. Roster, workflows, both, neither?**

It depends on whether answering fans out:

- With no fan-out, use neither. The same goes for simple or single-step agents.
- If the bot delegates a question's reading to copies of itself, give it a roster (`subagents.predefined_agents`, the agents that it hands tasks to) with workflows disabled.
- If you want a team of helpers or specialists, enable dynamic workflows, which let the agent run many agents in phases, and set a session budget.

For the second case, write `workflows: {"type": "disabled"}` explicitly, because workflows are on by default on the `multiagent_20261001` type. That type needs the `managed-agents-2026-04-01` beta header, and Amazon Bedrock takes only `coordinator`.